Anthropic's 2025 Claude 4 Invite Sweepstakes, a Claude.ai referral promotion, limited participation by place of residence. Eligible locations were the United States (excluding Florida, New York and Rhode Island), Argentina, Austria, Barbados, Bermuda, France, Germany, Ireland, Japan, Latvia, New Zealand, Serbia, South Africa, South Korea, Switzerland and the United Kingdom. The sweepstakes was void where prohibited.